Mei built an internal service that hands Claude in Office its per-user settings, and the service rejects every sign-in token because the token's audience is an app ID her company never registered.

By default, the Claude Office add-in requests its Entra token as Anthropic's multi-tenant app (`c2995f31-…`), so the token's `aud` (audience) claim is that app's GUID. When a bootstrap endpoint or token-exchange service requires `aud` to match an app in the customer's own tenant, the manifest sets `graph_client_id=<your-app-guid>`.

Two limits apply. With `graph_client_id` alone, the add-in still sends an ID token: `aud` is now Mei's app GUID, but there is no `scp` (scope) claim. Also, the claude-for-msft-365-install plugin's consent command covers only Anthropic's default app, so her own app needs its own registration steps, including redirect URIs, API setup and admin consent.